The `scope` field of a Developer API key on Claude Platform carries the default workspace's `wrkspc_` ID when the key is scoped to that default workspace. Scope in general is either one workspace or the organization, and it determines how a Claude API request picks its workspace. A workspace-scoped key can access only resources within its workspace. An organization-scoped key chooses by sending a workspace ID header on each request.